**Submissions: plugin bundle statuses in the Claude developer portal**

**Submissions** is the place in the Claude directory's developer portal from which a developer opens a plugin bundle to check on it. The status sits next to the plugin's name, and a card under it says what happens next. A plugin bundle shows one of nine statuses: **Draft**, **Scanning**, **Needs changes**, **In review**, **Approved**, **Published**, **Not live yet**, **Delisted** or **Withdrawn**.